The Owner and Primary Owner roles are the ones that revoke a Tunnels API key in Claude Enterprise. The engineer migrating an MCP tunnel from the research preview asks one of them to do it. In claude.ai, the Owner opens **Organization settings > Tunnels**, finds **Tunnels API**, and clicks **Manage keys** beneath it to revoke the key that was used for the install.